**Can I define a tool inside a message?**

*Our connector re-lists its tools partway through a chat, and I'd like to put the definition in the conversation itself. Is that generally available on the Claude API?*

It is a beta feature. Defining a tool inside a message requires the beta `inline-tools-2026-09-15`, and it belongs to mid-conversation system messages and tool changes.

The beta is relevant to preserved thinking, which on models such as Claude Fable 5.1 ties each `thinking` block to the tools and messages before it. Without `inline-tools-2026-09-15`, a connector that re-lists, or a same-name tool definition change, has no natural append-only form. In that case you measure the reasoning lost and explicitly choose a mismatch setting for production.